**The second call of an MCP upload: state and call checks**

The second call of a file upload from Claude repeats the first call's arguments and adds `requestState` to `params`. It doesn't prove that the bytes arrived. Under the experimental `io.modelcontextprotocol/files` extension, the remote MCP server first verifies that it issued `requestState` and that the value hasn't expired or been used. Next it compares the tool name, the arguments, and the user with what `requestState` holds. Arguments are compared as JSON values, so member order and number spelling don't matter. A failure in either step returns JSON-RPC error `-32602`.